**Does Claude Tag remember earlier Slack conversations, or does each thread start cold?**

It remembers within a channel. Claude Tag, Anthropic's product for tagging @Claude in Slack, has memory across threads and across days inside a channel. Its context can draw on previous conversations and on channel-scoped memory, meaning memory tied to that particular channel. Anthropic's illustration is a standup meeting: what happened in Monday's standup can still be referenced on Thursday without anyone repeating it. A new thread in the same channel can therefore build on what was discussed there earlier.